When a web app needs a Zoom meeting confined to one DOM element, with the app's own interface arranged around it and UI elements that can be extracted and customized, the Zoom Meeting SDK mode to use is Component View. If the goal is instead the traditional Zoom UI taking up the whole page, the matching mode is Client View. The Zoom plugin's Embed Meetings guide draws this distinction.